Halfway through a hackathon, a student building a campus lost-and-found bot keeps guessing at option names and losing minutes to each wrong guess. The Anthropic CLI (`ant`), which exposes every Claude API resource as a shell subcommand, can describe itself at two levels.

```sh
ant --help
ant messages create --help
ant beta:agents retrieve --help
```

`ant --help` lists the resources. Appending `--help` to any subcommand shows the flags that it accepts, so the second line covers sending a message and the third covers fetching an agent.

Commands have the form `ant <resource>[:<subresource>] <action> [flags]`, which gives her an order to work in: find the resource in the top-level list, choose an action, then check its flags. Beta resources such as agents and sessions are written with the `beta:` prefix.